**Five Zoom web features that phone users go without**

A participant who joins an embedded Zoom meeting from a browser on a phone can't send a screen share, use a virtual background, edit the whiteboard, use Stay Awake or use remote control. These five gaps are the mobile limitations, covering both iOS and Android, of the Zoom Meeting SDK for Web. They are documented in the browser-support reference that ships with the partner-built Zoom plugin for Claude, found under `partner-built/zoom-plugin` in `anthropics/knowledge-work-plugins`.